Researching the law and checking cited authorities from Claude are the tasks reflected in seven tool names. Four refer to research and search: `start_research`, `search_legal_documents`, `get_legal_document` and `search_courts`. Three refer to authorities: `match_authority`, `get_authority_match` and `show_cited_authorities`. All seven are on the tool list of the Clio plugin, which brings Clio's legal AI agent Vincent into Claude.